**Cooke's contract upkeep with Claude**

Cooke, the family-owned seafood company that runs contract management on Claude and monday.com together, has Claude automate reporting and data preparation for its contracts. This automation keeps lifecycle workflows accurate across 130 contracts. Anthropic's article of August 20, 2026 on monday.com notes that the same upkeep work used to be tedious and manual.